**Which web search and web fetch options make it across to Claude Managed Agents, and which get dropped?**

Four fields carry over from the Messages API under the same names: `allowed_domains`, `blocked_domains`, `max_content_tokens` and `user_location`. Three are not available in Claude Managed Agents (beta): `max_uses`, `citations` and `cache_control`.

The placement differs as well. You set the four supported fields once, on the `web_search` and `web_fetch` entries of the agent toolset's `configs` array, and stop sending them on every request.

Casing depends on the SDK language. Java and PHP write `allowedDomains`, `blockedDomains`, `maxContentTokens` and `userLocation`. C# and Go write `AllowedDomains`, `BlockedDomains`, `MaxContentTokens` and `UserLocation`, and they name the array `Configs`.